After sign-in, a lab technician's Zoom Windows app has to keep running, do its own tasks, and still shut down when Windows asks it to quit. The main loop in the Zoom plugin's Windows Meeting SDK complete example handles all three:

```cpp
while (!g_exit) {
    MSG msg;
    while (PeekMessage(&msg, NULL, 0, 0, PM_REMOVE)) {
        if (msg.message == WM_QUIT) {
            g_exit = true;
            break;
        }
        TranslateMessage(&msg);
        DispatchMessage(&msg);
    }

    // Do other work
    std::this_thread::sleep_for(std::chrono::milliseconds(100));
}
```

The non-blocking `PeekMessage` keeps SDK callbacks flowing and leaves room for the technician's own code. On `WM_QUIT`, the exit flag `g_exit` is set and the inner loop breaks, which ends the outer loop as well. The 100-millisecond sleep keeps the loop from spinning the CPU.